**Is Claude's prompt cache shared across models? Asking because my cost search tries several model tiers.**

No, the prompt cache is per-model. What was cached for one Claude model doesn't carry over when you send requests to another, so a healthy result on your previous model says nothing about the new one.

For a cost-reduction search, that means re-running the caching health check after every model decision. Confirm that cache breakpoints are set, that the cached prefix holds no dynamic content, and that `cache_read_input_tokens` is nonzero in the new model's responses.

Skip this and a cache problem can pass for model behavior: the new tier looks more expensive when the real cause is a cache that isn't being read. The same check applies after effort decisions.